**In May my 8 PM New York schedule shows up as `00:00:00Z`. Is it pinned to that UTC time, so that it slips to 7 PM local in winter?**

No. Scheduled deployments in Claude Managed Agents (beta) match the wall clock of the configured timezone literally. The expression `"0 20 * * *"` with `America/New_York` fires at 8:00 PM local time under both EDT and EST, so the UTC time is what shifts between seasons.

The two daylight saving changeover days are the exception. On the spring-forward day, a local time that doesn't exist, such as 2 AM, is skipped. On the fall-back day, a local time that occurs twice fires twice. An 8 PM schedule touches neither case.